Lena builds internal tools for a publishing house. For one lookup of a Claude Managed Agents agent in Terraform, she needs to send an extra beta flag, and she wonders whether adding it will drop the flags already in use. The `anthropic_beta_agent` data source in the Anthropic Terraform provider (public beta) has an optional `betas` argument, a List of String, whose values go into the `anthropic-beta` header.

```hcl
data "anthropic_beta_agent" "editor" {
  agent_id = var.agent_id
  betas    = var.extra_betas
}
```

Her values are added, not substituted. The header value `managed-agents-2026-04-01` is always sent, and the `betas` set on the provider are sent as well, so Lena only lists the additional values that this lookup needs.